**I keep getting pointed to AWS's "Anthropic model cards." What would I actually find on one?**

Each card covers one Claude model on Amazon Bedrock and is useful for three things. It lists the model's inference profile IDs (a routing prefix plus the base model ID, as in `us.anthropic.claude-opus-5-6`) along with the regions where each ID works. It can also show regions where the base model ID works by itself, an exception to the HTTP 400 error that unprefixed IDs get in most regions. Finally, the card for Claude Opus 5.6 has the instructions for turning on 30-day data retention, which that model needs when your account isn't confirmed for zero data retention.